`phone:write:admin` is the Zoom classic OAuth scope associated with call-handling group APIs, which the Zoom plugin for Claude (anthropics/knowledge-work-plugins) does not list under `phone:write`. They include "Create a call queue", "Add members to a call queue" and "Assign numbers to a call queue", as well as creating, updating and deleting shared line groups. The scope also covers managing monitoring groups and call pickup group members, adding and updating call handling settings, and "Update an auto receptionist policy".